**Q: What can I actually hand to `addTools()` on the TypeScript SDK's tool runner? Anything that works in `tools`, MCP included?**

Almost. In the Anthropic TypeScript SDK, `BetaToolRunner.addTools()` (which needs `betas: ['inline-tools-2026-09-15']`) takes the same two kinds of tool that `tools` does: runnable tools, meaning tools with a `run` function built by helpers such as `betaZodTool`, and raw tool definitions. The whole definition is sent to the model in both cases.

Two things are excluded: a runnable toolset, such as a browser or computer toolset, and a raw definition of a toolset the runner already has.

MCP has an extra condition. An `mcp_toolset` definition also needs its server listed in `mcp_servers`, and `addTools()` doesn't change `mcp_servers`.